**No backup involved, just redeployed the previous release. Why a key error?**

*Self-hosted Claude Managed Agents. I thought encryption key trouble only came with restores, but the old server logs `sealed under a different encryption key`.*

A redeploy can hit it too. The older server needs the keys from your encryption key rotation:

* Put your newest encryption key in `CMA_STORE__CREDENTIALS_ENCRYPTION_KEY`.
* Copy the new release's value of `CMA_STORE__CREDENTIALS_ENCRYPTION_KEYS_RETIRING`, if the new release has one, into the same variable for the old server.

Kubernetes installs keep these in the `cma-server-keys` Secret, and Docker Compose installs keep them in the old `.env`. Start the old server again after setting them.